**Availability of project and project tag grouping**

Project grouping and project tag grouping let a Usage and Cost Analytics API report break usage and cost down by claude.ai project, or by a label on the project such as `cost_code`. Both are in beta, under the beta header `analytics-usage-cost-2026-08-24`. Only Claude Enterprise organizations can use them, and the organization must also have access to project tags. An organization on Claude Console uses the same API differently: it breaks down cost by workspace.